**Q: We deploy our Claude Enterprise MCP tunnel with `kubectl apply`, and I can't get setup to run. What am I missing?**

Nothing is missing: setup doesn't run in your configuration. MCP tunnel setup is not run when the install's certificate option is your own server certificate, and `kubectl apply` deployments, Kustomize included, require exactly that option.

The condition is tied to the certificate option, so any install that uses its own server certificate behaves the same way. Using your own certificate authority (CA) is a different case. With your own CA, setup can still be run. On Helm, for example, you add `--set setup.force=true` after `-f values.yaml` when you apply the change.